Two-cell ablation is the name of a small experiment on a Claude prompt. One cell runs the cleaned opener alone, and the other runs the cleaned opener plus the block under suspicion, such as a forced-reasoning ritual. Comparing the two cells on the eval is cheap and settles whether the block is load-bearing, meaning that results depend on it. The answer holds at the scale that the test can detect.